Adding compaction or context editing to a C# application has a consequence for how it calls Claude: the request goes through the beta client path. The Anthropic C# SDK treats the config types for both features as beta-endpoint types, so they are used with `client.Beta.Messages.*`. The request object should then be the beta `MessageCreateParams` too, since that type has to match the client path. Both the configs and that request type come from `Anthropic.Models.Beta.Messages`.

```csharp
// context-editing and compaction configs, beta MessageCreateParams
using Anthropic.Models.Beta.Messages;
```